`mcpdod` is the background daemon that the MCP Inspector's `mcpdo` command (Inspector v2) uses to keep MCP server connections open between commands. It writes four files of its own, all in the daemon directory: `mcpdod.sock` (the IPC socket, present only on Unix), `mcpdod.lock` (the single-instance lock), `mcpdod.token` (the IPC bearer token) and `mcpdod.log` (the daemon's stderr). The directory comes from `MCP_INSPECTOR_DAEMON_DIR`, then `MCP_STORAGE_DIR`, and otherwise defaults to `~/.mcp-inspector`.